**Q: A colleague told me TRY used Claude Enterprise for just a handful of pilot tasks and got proposals out about 30% faster. Does that match the published numbers?**

No, both parts are off. Anthropic's case study on TRY, the Norwegian advertising and marketing group, reports 40% faster proposal development with Claude Enterprise, which it links to improved competitiveness. The 30% figure is a different result: the reduction in time spent on routine tasks. As for scope, the case study says TRY implemented over 50 use cases across its creative, strategy and technical teams, which is far more than a handful of pilots.